**Files API: mandatory for fetching Skill documents**

The Files API must be used to download any document that an Agent Skill creates through the Claude Messages API, and that holds for Excel, PowerPoint, PDF and Word output alike. Skills write their files during code execution. For every created file, the response supplies a `file_id` inside its code-execution tool result blocks, and the Files API exchanges that ID for the actual content. In the Python SDK the call is:

```python
file_content = client.files.download(file_id=file_id)
```